**Tidying up session threads in the TypeScript SDK for Claude Managed Agents. `sessions.threads` has no `delete`. Is my SDK version broken?**

Your install is fine. In Claude Managed Agents (beta), Session Threads have no `delete` method in Python, TypeScript or Go. The thread methods are `client.beta.sessions.threads.list`, `retrieve` and `archive`, and `archive` is the only way to retire a thread. Agents follow the same rule: `client.beta.agents` offers `create`, `retrieve`, `update`, `list` and `archive`, with nothing for deletion. In Go, the calls are `client.Beta.Sessions.Threads.Archive` and `client.Beta.Agents.Archive`. Take care with agents in particular, because archiving an agent is permanent and there is no unarchive.